**Q: I keep hearing "agentic coding." Isn't that just a new name for AI code generation?**

Not as Anthropic uses the term. Anthropic's guide on scaling agentic coding across an organization describes agentic coding tools as a leap beyond traditional AI code generation. It defines them as AI systems that act as autonomous coding agents. In the guide's account, these tools can understand context, plan an approach to a problem, and execute an entire coding task with minimal human oversight. The defining features are therefore planning and carrying out whole tasks largely on their own, with a person still involved but only minimally.